**Authenticating with Owkin credentials in Claude**

A researcher who has an account on Owkin's platform and wants to use Pathology Explorer, Owkin's pathology agent, from their own Claude account starts in Settings > Connectors. There they look for "Owkin" and click "Connect". Instructions follow for entering their Owkin credentials, and completing that authentication connects the Owkin connector for that individual Claude user.